Credibility with a maintainer comes more from something runnable than from prose, according to Anthropic: a failing test case or a proof-of-concept the maintainer can execute outweighs any quantity of explanation. Evidence that the reporter knows the codebase well enough to fix the bug within the project's conventions comes from a fix the reporter would accept in the maintainer's place. Anthropic's "Preparing your security program for AI-accelerated offense" therefore asks vulnerability reporters to supply a working reproduction and a proposed patch.